A hardware startup's firmware developer has a repository, a folder of datasheets, and a stream of tasks that need both. He wants every task to begin with the code and the reference files already in reach.

In Claude Code Projects (public beta), every cloud thread, a cloud session Claude starts for a task, clones the project's repositories, can read the project's folders and files under `/mnt/project-files`, and runs in the project's cloud environment.

He adds the repository and picks the environment in **Project settings > Environment**. Asking Claude in the project conversation to add a repository to the project works too. The datasheets go in through the project's **Context** tab, where files and folders are added.

A thread that runs on his own computer through Remote Control is different: it uses that machine's files, tools, and settings instead of the cloud environment.